**So say I've got the example `code-quality` plugin. How would I actually run its lint and test features, and what would I see?**

You would start a `claude` session and type them as slash commands. The standard plugin example in Anthropic's plugin-dev plugin-structure skill illustrates both with sample output. `/lint` sorts findings into Critical Issues, Warnings and Style Suggestions, each with a file and line number:

```
$ claude
> /lint
Running linter checks...

Critical Issues (2):
  src/api/users.js:45 - SQL injection vulnerability
  src/utils/helpers.js:12 - Unhandled promise rejection
```

`/test` reports passed, failed and skipped counts (245, 3 and 2 in the sample), a coverage percentage (87.3%), a list of untested files, and details of the failed tests.